A concision instruction in the prompt decreases the verbosity of Claude Opus 4.8. An example:

```text
Provide concise, focused responses. Skip non-essential context, and keep examples minimal.
```

Further instructions can target specific kinds of verbosity that you observe, such as over-explaining. Positive examples, which demonstrate communication at the appropriate level of concision, tend to be more effective than negative examples or instructions that say what not to do.